`anthropic_beta` is the request body array that carries the beta value for Claude's `computer_20251124` computer use tool on Amazon Bedrock's InvokeModel API (`bedrock-runtime`). With that API, `computer-use-2025-11-24` belongs in this array instead of in a header. The relevant fragment of the body looks like this:

```json
{
  "anthropic_beta": ["computer-use-2025-11-24"]
}
```